Enterprise Frontier Safeguards (EFS) on Amazon Bedrock is provisioned through AWS. Both steps, getting access and setting the feature up, happen on the AWS side, and neither is done in the Claude Console. A team that runs Claude on Bedrock and wants EFS therefore works with AWS from the start. The Bedrock version of EFS is in beta.